**`json.dumps` for the invalid-input wrapper in Python**

`json.dumps`, from Python's JSON library, serializes an object and escapes quotes and other special characters correctly. That is why a JSON library, and not string concatenation, should build the `INVALID_JSON` wrapper, the object that returns unparseable tool input to Claude when fine-grained tool streaming on the Claude API delivers invalid JSON.

```python
import json

raw_input = '{"filename": "poem.txt", "lines_of_text": ["The Wand'
content = json.dumps({"INVALID_JSON": raw_input})
```

The resulting string becomes the `content` of an error `tool_result`, except for a strict tool call whose block stays open, which is left out of the next request.